Every Sunday, Luis, an amateur cyclist in Denver, types his weekly fitness numbers into a spreadsheet to see whether his training is going anywhere.

Claude on Android can read and analyze his health and fitness data from Health Connect, Android's centralized platform that gathers such data from fitness apps and wearables. He can ask, "How active have I been this week?" Claude requests access if it isn't already granted, then helps him understand patterns, track progress toward goals and see trends in native charts.

The health features are in beta on Pro, Max and Ultra plans only, require Android 14 or later and Health Connect, and are currently limited to users in the US. Claude is not a medical device and cannot provide medical guidance. If a trend worries Luis, he should consult a licensed professional, as users always should.